Before shipping a lesson-booking plugin, a driving school's developer wonders whether her wordy root skill file will be refused. Its header has an 80-character name and a 700-character summary, and it also declares `commands`.

In an upload through the Plugins API for Claude Enterprise, a top-level `SKILL.md` that declares plugin components contributes values to the manifest, and long ones are truncated there. The frontmatter `name` becomes the manifest's `displayName`, cut to its first 64 characters. A `description` that the manifest takes from that file is cut to its first 500 characters. She would lose the last 16 and 200 characters.

A value that `plugin.json` also sets comes from `plugin.json`, so she can write both herself in `.claude-plugin/plugin.json`, keeping `displayName` within 64 characters and `description` within 500:

```json
{
  "name": "lesson-booking",
  "displayName": "Lesson Booking",
  "description": "Schedules driving lessons."
}
```